Letting Claude operate a member's computer from a web chat, a mobile chat or a scheduled task's cloud run isn't possible in a Claude Enterprise organization using customer-managed encryption keys (CMEK). The setting responsible, Computer access, is locked off. Claude Desktop chats on that same computer fall outside its scope. Browser use is handled separately by Claude in Chrome, which admins configure through its own item under **Organization settings** in claude.ai.